The URL Generator, found under OAuth2 in the Discord Developer Portal, is used to invite the bot for the Claude Code Discord plugin to a server. The user selects the `bot` scope and the Guild Install integration type, and enables View Channels, Send Messages, Send Messages in Threads, Read Message History, Attach Files and Add Reactions. The invitation is needed because Discord won't let anyone DM a bot without sharing a server with it. DM-only use technically requires zero permissions, but enabling them now saves a trip back when guild channels are wanted later.